**`anthropic.message.stop_reason` as an alert condition**

`anthropic.message.stop_reason` is a response attribute on the OpenTelemetry spans that the Anthropic Python SDK emits for Messages API requests. It carries the stop reason of Claude's message, for example `end_turn`. The value worth an alert is `max_tokens`, which marks a truncated answer. In an observability backend, set an alert on spans where `anthropic.message.stop_reason` equals `max_tokens`. The limit that the request asked for is on the same span as `gen_ai.request.max_tokens`. SDK tracing is in beta, which means attribute names can change between versions.